**Q: We run a Claude Managed Agents job overnight from Java, with the `auto` permission policy. No one's around to approve anything. Can I just have the code approve whatever pauses so the job keeps moving?**

Don't do that. When no person is watching the run, answer paused calls with `deny`. Replying `allow` to every paused call is never the right approach, whether the run is overnight or not.

For background: `auto` is the permission policy, available from Java SDK 2.63.0 and built with `BetaManagedAgentsAutoPolicy.builder().build()`, under which a tool call can stop and wait for your approval. The loop in your application that streams the session's events supplies the answer. For your overnight job, that loop is the place to put the rule, and its reply to a paused call should be `deny`.